**Comparing the Tool Groups in Claude's Slack Connector**

The Claude marketplace listing for the Slack connector, which connects Claude to Slack, names 11 tools. A tool here is a named operation that the connector offers to Claude. Sorting the names by what they refer to gives four groups of different sizes.

| Group | Count | Tools |
|---|---|---|
| Search | 4 | `slack_search_public`, `slack_search_public_and_private`, `slack_search_users`, `slack_search_channels` |
| Canvas | 3 | `slack_create_canvas`, `slack_update_canvas`, `slack_read_canvas` |
| Other reading | 3 | `slack_read_channel`, `slack_read_thread`, `slack_read_user_profile` |
| Sending | 1 | `slack_send_message` |

Search is the largest group. Two of its four names state a scope, either public alone or public and private together, and the other two state a target, users or channels.

The canvas group is defined by its object rather than by its verb. Its three tools apply three different verbs to a canvas: create, update, and read.

Outside the canvas group, three more tools read from Slack, covering a channel, a thread, and a user profile. If `slack_read_canvas` is counted with them, four of the 11 names begin with `slack_read_`, the same number that begin with `slack_search_`.

Sending is the smallest group, since `slack_send_message` is the single tool listed for sending messages. The four groups add up as 4 + 3 + 3 + 1, which accounts for all 11 tools.